**Broken JSON came back for a tool call with `eager_input_streaming` enabled. Run the tool anyway, or what?**

Don't run it. Under fine-grained tool streaming on the Claude API, which `eager_input_streaming: true` enables for a user-defined tool, the accumulated input can turn out invalid or incomplete because the server doesn't validate it. A tool can't execute on such input, so tell Claude about the failure in a tool result. Send a `tool_result` block with `is_error` set to `true`, and put the raw text in its `content` as a serialized `{"INVALID_JSON": "..."}` object. One exception: if it is a strict tool call whose block stayed open, omit that call from your next request.